Two unlinked accounts serve a podcast-research tool: one runs overnight jobs and the other handles daytime chat. Both use Claude Haiku 5.5 and share stored conversations unchanged. Daytime replies succeed but seem to have lost the overnight reasoning.

The cause is the account rule in preserved thinking. A `thinking` block from Claude Haiku 5.5 works only in the account that produced it or one linked to it, the same rule that Claude Sonnet 5.5 follows. When another account sends the block, the API drops it before the model sees it, and the request succeeds. On the Claude API and Google Cloud Vertex AI, the beta header makes the drop visible:

```
{"type": "thinking_dropped", "reason": "organization_binding_mismatch", "path": ...}
```

Without the header it is silent, and `prefix_mismatch_behavior` has no effect on it. Each conversation should stay on one account or linked accounts.